Students on a robotics team use an editor plug-in that debugs their motor-control code. They complain that a one-line fix arrives with three approaches it then rejects, several paragraphs on why the bug happened, and a comment above each line saying what that line does. The plug-in calls Claude Fable 5 with no guidance on length.

This is known un-steered behavior. Claude Fable 5 can elaborate past what a task needs, most of all at higher settings of effort, the control that balances intelligence, latency, and cost. Typical forms are surveying options it won't pursue, explaining root causes at length, producing heavily structured pull request descriptions, and writing comments that narrate the next line.

The developer doesn't have to prohibit each form by name, because a short brevity instruction is equally effective. Such an instruction tells Claude Fable 5 to lead with the outcome and to drop details that don't change what the reader would do next.